An admin at a nutrition counseling startup has found the **HIPAA compliance** card in the Claude Console, but the step for accepting the agreement isn't available yet. Legal has a copy of the contract from an old email thread, so nobody has downloaded anything.

The self-serve flow for HIPAA readiness unlocks in order, with each step becoming available after the prior document is downloaded:

1. Download the Business Associate Agreement (BAA).
2. Download the HIPAA Implementation Guide.
3. Accept the agreement as an authorized legal representative of the organization.

Enablement is bound to the exact BAA version downloaded, so legal should review that file rather than the emailed copy. The person who accepts must be an authorized legal representative, and should know that the configuration is permanent once enabled.